**Q: I'm honestly lost with finance jargon. I don't even know what an APR is. Would Claude's Personal Finance feature talk over my head?**

It is built to avoid that. Personal Finance in Claude, the feature that reads the bank and card accounts you connect, answers in everyday language, and it explains any term that's new to you. Its answers come from your own balances and transactions.

Anthropic's November 5, 2026 announcement uses your exact case as an example: "What's an APR, and what has mine cost me this year?" Claude first explains the term, then adds up the interest you've been charged. You get the definition along with a figure from your own accounts. Claude can make mistakes, so Anthropic advises checking important figures with your bank.